**Adding a credential to a vault and listing a vault's credentials**

Putting a new credential into a vault with the Claude API means naming the vault in the request path: `POST /v1/vaults/{vault_id}/credentials`. Seeing which credentials a vault holds uses the same path with the GET method, `GET /v1/vaults/{vault_id}/credentials`. Because the vault's identifier is part of both paths, each call concerns one vault. These are Create a Credential and List Credentials in the beta Vaults API.